About 2 weeks of intensive planning is the figure given in the closing summary of a complete workflow for selecting a research problem. In return, the researcher is said to come away with four things: comprehensive documentation, clear criteria for decisions, materials for communicating the project, and living documents that are revised over time for ongoing guidance. Every step in the workflow builds on the one before it. The estimate and the list belong to Skill 9 (Meta-Framework) of the scientific-problem-selection skill in Anthropic's bio-research plugin.